Token counting and batch processing are both missing from Claude for Foundation Models, the beta Swift package for iOS 27, macOS 27, visionOS 27 and watchOS 27 (all in beta). The package makes Claude usable through Apple's Foundation Models framework and exposes only the capabilities that the framework's provider protocol can express. Neither feature has a representation in that protocol. What the package does support includes `respond(to:)`, streaming, guided generation and tool calling on a `LanguageModelSession`.